**Mods still running despite an early-access environment variable**

If mods (plugins that execute code within Claude Code) remain active on a machine where an early-access variable was set to `0`, the version explains it. From v2.1.287 onward, Claude Code pays no attention to `CLAUDE_CODE_ENABLE_FUNCTION_HOOKS` at any value. The replacement for keeping users' mods out is a managed settings option on the built-in guard, named `allowManagedModsOnly`.